Ben's home-made tally shows more cut-short sessions than the session lifecycle counters do, and he suspects a bug.

He tallies `CLAUDE_RUNNER_EXIT_REASON` in the `post-session` lifecycle hook, the script a Claude Code self-hosted environment runner (public beta on Team and Enterprise plans) runs after the Claude Code child exits. The hook reports `interrupted` when the session was stopped or taken off the runner, for example when:

- the runner released the session to free the slot
- the session timed out at startup
- the server moved it off this runner
- the runner's poll noticed an archive or delete before the process exited
- the runner was draining
- the session outlasted its `--kill-session-after-min` limit

The mismatch is expected. The session lifecycle counters count a release, a startup timeout, a server move, and an archive or delete that the poll noticed first as `completed`.